The moment a response stream opens and the moment the first complete assistant message arrives are two separate points, and the TypeScript Agent SDK times both in milliseconds. The first `message_start` stream event marks the earlier point, reported as `ttft_stream_ms`. The complete message marks the later one, reported as time to first token in `ttft_ms`. Subtracting the smaller from the larger gives the time spent streaming the first message. Only success results of `SDKResultMessage` carry them.

```typescript
import { query } from "@anthropic-ai/claude-agent-sdk";

for await (const message of query({ prompt: "Hello" })) {
  if (message.type === "result" && message.subtype === "success") {
    console.log(message.ttft_stream_ms, message.ttft_ms);
  }
}
```